**`custom_id` and `params` in a Message Batch request**

`custom_id` and `params` are the two required parts of every request in a Message Batch, a group of requests sent to the Claude API together. `custom_id` is an ID that you choose, and it comes back with the result. `params` is the request itself, holding the same fields that you pass to `client.messages.create()`, such as `model`, `max_tokens` and `messages`. In the Python SDK, one request looks like this:

```python
from anthropic.types.message_create_params import (
    MessageCreateParamsNonStreaming,
)
from anthropic.types.messages.batch_create_params import Request

request = Request(
    custom_id="tkt-20931",
    params=MessageCreateParamsNonStreaming(
        model="claude-opus-5-5",
        max_tokens=4096,
        messages=[{"role": "user", "content": "Summarize this support ticket in one sentence:\n\nMy order has not arrived."}],
    ),
)
```